Dara, a contractor building a Windows desktop app that joins Zoom calls, has fifteen required callbacks across two listener classes and wonders how much code each one deserves. The Windows Meeting SDK virtual method implementation guide in the partner-built Zoom plugin (in the anthropics/knowledge-work-plugins repository) describes three patterns for these C++ callbacks.

The first is the minimal empty stub, for a method whose functionality the app doesn't need. The second is the logging implementation, recommended for debugging, which prints a line so you can see when the callback fires. The third is the full implementation, meant for important callbacks such as `onMeetingStatusChanged`.

Every pure virtual method (one declared with `= 0`) must be implemented, but not every one needs real logic. Dara can stub `onLogout()`, log `onZoomIdentityExpired()`, and write the full version for meeting status changes.